A real-estate listing writer built on Claude Opus 5 has two independent admin settings: one turns the model's reasoning step off, and the other picks an effort level. Most combinations work, but the top two effort levels fail with a 400 whenever reasoning is off.

This is a rule of the Claude API for that model. Claude Opus 5 accepts `thinking={"type": "disabled"}` only when `output_config.effort` is `high` or lower. Combining disabled thinking with `xhigh` or `max` returns a 400. In the Python SDK, this pair of arguments is valid:

```python
thinking={"type": "disabled"},
output_config={"effort": "high"},
```

The admin panel can limit effort to `low`, `medium` or `high` while reasoning is off. To use `xhigh` or `max`, the request omits `thinking` or sends `{"type": "adaptive"}`, which both run adaptive thinking on Claude Opus 5.